**Do I have to pass the beta name myself when creating a Managed Agents environment?**

I've used other betas on the Claude API, and my habit is to specify the beta string by hand. Will `client.beta.environments.create` in the TypeScript SDK need that too?

**Answer:** No. When you create an environment for Claude Managed Agents through the SDK, it adds `managed-agents-2026-04-01` automatically. An environment is the reusable template from which session containers are started, and the call only needs to describe it:

```ts
const env = await client.beta.environments.create({
  name: "my_env",
  config: {
    type: "cloud",
    networking: { type: "limited", allow_package_managers: true, allow_mcp_servers: true },
  },
});
```

The beta identifier appears nowhere in that code, and the request still carries `managed-agents-2026-04-01` because the SDK supplies it.